**Q: I have hooks written in the settings format and want to move them into a Claude Code plugin. I think I need to wrap them first. True?**

A: True, going by the plugin-dev hook-development skill. It says that hooks in user settings, `.claude/settings.json`, use a direct format: the events sit at the top level, with no wrapper and no description field.

```json
{
  "PreToolUse": [...],
  "Stop": [...],
  "SessionStart": [...]
}
```

The event structure itself is the same in both places. When it goes into a plugin's `hooks/hooks.json`, the skill says to wrap it in `{"hooks": {...}}`, because the plugin format requires a `hooks` field around the events. The plugin format also permits an optional `description` field, which the skill's settings format does not have.